**Finding the ID of a newly created organization marketplace**

After an admin creates an organization marketplace, Anthropic's Compliance API feed holds an activity for the creation, and that activity always includes the marketplace's tagged ID. The ID is the string in the required `marketplace_id` field. Creation events are selected by the activity type `marketplace_created`:

```
GET /v1/compliance/activities?activity_types[]=marketplace_created
```